A bookstore chain gives one developer two weeks to show whether a shopping assistant is worth funding. She opens Claude for commerce, Anthropic's open-source blueprint for shopping and merchant agents, and sees that the shopping agent's backend interface spans catalog, cart, preferences, order, policy, and fulfillment services. Connecting all six looks like far more than two weeks of work.

A pilot does not need the whole interface. It can implement search and product details and stub the rest, meaning the remaining methods get placeholder implementations instead of connections to real services.

She connects search and product details to the bookstore's real catalog and leaves the other parts stubbed. The shopping agent states products, prices, and availability only from tool results in the conversation, so those two pieces supply real titles for the demo. The repository's backend guide covers checkout hand-off for later work.